**Q: "5m cache writes", "1h cache writes", "cache hits and refreshes" in Claude API pricing: what's each one charging for? Is 5m five million?**

The "5m" means five minutes. A 5m cache write is the charge for writing a prompt prefix (the opening part of a prompt) to Claude's 5-minute prompt cache. A 1h cache write is the charge for writing a prefix to the 1-hour prompt cache.

"Cache hits and refreshes" covers the other direction: reading a prompt prefix out of the cache. That read also refreshes the cached prefix, and one rate covers both.

On Claude Sonnet 4.6, for example, a 5-minute write costs $3.75 per million tokens, a 1-hour write costs $6, and a hit costs $0.30.